Finding the most recent version of an Agent Skill takes a single request in the current Claude Skills API: `GET /v1/skills/{skill_id}/versions/latest`. The Skill itself also carries a pointer, an ID like `"skver_01AbCdEfGhIjKlMnOpQrStUv"`, in the field `latest_version_id`. If you see a timestamp-style string like `"1759178010641129"` instead, counted in epoch microseconds, it is the `latest_version` field returned under the `skills-2025-10-02` beta header.